**Troubleshooting: five Claude Code symptoms addressed in version 2.1.275**

All of the changes below shipped in Claude Code 2.1.275 on September 17, 2026. Run `claude --version` first to see whether an installation includes them.

**`browser_batch` returns "Permission denied" after a redirect.** This affected Claude in Chrome in auto mode, where a classifier approves calls. The release made classifier-approved calls skip the extension's per-site check, matching what bypass mode does, and that fixed the error.

**A session exports no telemetry and gives no sign of it.** A failing `otelHeadersHelper` could leave a session silently exporting nothing. Version 2.1.275 added a warning at startup when a configured `otelHeadersHelper` fails.

**An edit to a synced skill never shows up on claude.ai.** A change to a file in the synced account-skills folder is not saved to the account. Write and Edit results for those files were updated to say so and to describe how to save the change.

**`ListPlugins` omits a plugin installed with `/plugin`.** That is expected. The tool lists plugins enabled on the claude.ai account, not local installs, and its description was clarified so that Claude knows the difference.

**New session in VS Code keeps adding editor tabs.** New session in a Claude editor tab used to open another tab every time. After the release it opened in the sidebar when Preferred Location was set to Sidebar. The same update made a message sent while Claude is working wait at the bottom of the conversation until Claude starts on it.

**The fixed part of a custom system prompt is not cached globally.** Check whether the `--system-prompt` text contains a `__SYSTEM_PROMPT_DYNAMIC_BOUNDARY__` line. Starting with 2.1.275, the text above that line was cached globally, as the SDK's array form already was.